**Which optional headers can accompany a user profile lookup**

When you retrieve a user profile through the beta Get User Profile endpoint of the Claude API, three optional headers may go along with the request. Two of them carry a plain string: a version such as `2026-10-21` goes in `anthropic-version`, and a workspace ID goes in `anthropic-workspace-id`. The third carries a list rather than a single value, an array of `AnthropicBeta` entries, and its name is `anthropic-beta`.